The status page of a cloud vendor turns red at 2 p.m., and the developer of a restaurant menu-translation service notices that Claude calls are still going through. The affected system holds the company's encryption key. Is Claude unaffected?

Not for long, if the outage lasts. Under customer-managed encryption keys (CMEK), the key lives in the customer's key management service (KMS), and a KMS outage is one example of something that can stop Anthropic from reaching it. Requests that store data under the key might still succeed for up to 1 hour. After that, they fail until Anthropic can reach the key again.

Early successes aren't guaranteed, so the developer treats the hour as an upper limit and warns the restaurants now. On the Messages API, these failures arrive as a retryable 503 error with the code `cmek_key_unreachable`.